**`2/2` under `READY`**

`2/2` is the value each pod of a Helm-installed Claude Enterprise MCP tunnel should show in the `READY` column of this command:

```bash
kubectl -n mcp-tunnel get pods -l app.kubernetes.io/component=gateway
```

Being Ready takes at least one connection. When a pod remains short of `2/2`, follow the troubleshooting case for a rollout that doesn't finish. The value also affects log reading: an older `at capacity` line from a pod now at `2/2` doesn't call for the capacity troubleshooting case. Research preview tunnels follow these rules on release 3.0.0 or later.